Delegation and Diligence are two skills defined in the Claude Academy course AI Fluency for Small Businesses. Delegation is the decision about what is worth handing to AI in the first place. Diligence covers three duties toward the final product: verifying it, attributing it and owning it. Delegation comes ahead of the cycle of prompting and judging responses, and Diligence brings that cycle to a close.